Single-tenant isolation, human-governed actions and zero training on customer data are three assurances given for a Claude marketplace plugin that automates privacy operations tasks. The plugin's listing ties all three to a design that it names the "No-Compromise" architecture. The plugin making this claim is DataGrail, which runs tasks such as data subject reporting as agentic workflows within Claude.